**Waiting longer than 60 seconds for an MCP App download result**

Users can leave Claude's **Download file** dialog open past the 60 seconds that the MCP Apps SDK waits by default, and the request then fails with `Request timed out`. A developer of an MCP App, the interactive UI an MCP server shows in Claude, can extend the wait by adding a second argument to `app.downloadFile` (`@modelcontextprotocol/ext-apps` 1.1.2 or later). That argument carries a value in milliseconds under the name `timeout`, as in this TypeScript:

```ts
const request = {
  contents: [
    { type: "resource" as const, resource: { uri: "file:///report.csv", mimeType: "text/csv", text: "item,quantity\nmilk,2\n" } }
  ]
};
await app.downloadFile(request, { timeout: 600_000 });
```